For a batch that runs overnight, data arriving on an export schedule is already timely enough. On that reasoning, losing a live CMMS (maintenance system) connector such as Limble makes no meaningful difference to the overnight run, provided the freshness banner on the morning report labels maintenance as export-sourced and no reader takes it for live data. This is the position of the `daily-production-report` skill on Chain 3, "Morning plant pulse", in Anthropic's Claude for Manufacturing plugin.